`ant beta:sessions create` starts the test session for the claude-quickstarts Cloudflare Worker demo. With `$agent` and `$environment` holding the IDs from `claude-lock.json`, the test is:

```sh
ant beta:sessions create --agent "$agent" --environment-id "$environment" \
  --initial-event '{type: user.message, content: [{type: text, text: "Write hello.txt, read it back, then grep it."}]}'
npx wrangler tail
```

The initial event is a user message for the agent. The second command shows the Worker's logs, where lines such as `[webhook] polled work=...` and then `[runner] dispatched tool=write ...` appear.